An individual fleet user depends on an administrator before Claude can work with their organization's Samsara data, because MCP access has to be enabled by an administrator in that organization. There is also a possible billing effect: the activity may be counted toward the Samsara plan and AI credits that the organization holds. Both points apply to Samsara MCP, a plugin found in the Claude marketplace.